**Does a new message start a new turn with Managed Agents async tools?**

*I sent a second message while a script was still working, expecting per-turn limits to reset. They didn't. This is Claude Managed Agents, beta, with async tools.*

A message doesn't always begin a fresh turn. With async tools, where the agent makes its tool calls from scripts, one turn can cover several messages. It continues until no script is open, unless a stop ends it first.

Your second message was read by the agent while a script was open, so it became part of the turn already under way. The limits that apply to a turn go on accumulating across all messages the agent reads before that turn ends.